**Browser use combined with other tools**

The browser use tool (`browser_toolset_20260801`) can be used alongside other tools in a Claude API request, and its token figures cover only browser use. The computer use tool, the bash tool, the text editor tool, and any tools the developer defines each have their own token costs. Those costs are added to what browser use consumes, so the roughly 6,600 tokens for the default browser members isn't the total for a multi-tool request.